A teaching assistant on a lab machine running a Claude Code version older than v2.1.251 tries to start a cloud session from a local repository. The repository bundle fails to upload, and the message closes with `Please set up GitHub on https://claude.ai/code`. She repeats the setup steps and wonders what she missed.

She may have missed nothing. Before v2.1.251, Claude Code ended the message with that setup advice even when its check for cloning from GitHub had failed only transiently, for instance on a network error or timeout. Setup steps can't clear a transient failure. From v2.1.251 on, that case ends with `The GitHub App preflight failed transiently (network or service hiccup) — retry in a moment to start from GitHub instead`, and the remedy is to rerun the command after a moment.